**What should I clean up after a Continue with Claude test run?**

I just went through the whole flow on my connector's test page on claude.ai, and it all passed. Do I simply close the tab, or is something left behind?

**Answer:** Three cleanup actions finish a test of sign-up from your connector, which is part of the signing in with Claude beta. Remove the connector from Claude, delete the account that the test created in your product, and log out. The last two also restore what a fresh test requires: your product should have no account under the testing Claude account's email address, and the browser shouldn't be logged in to your product.